Two engineers maintain a product whose code was rushed out as a minimum viable product (MVP). Features are piling up, the old code needs migrating, and nobody new is being hired soon.

Claude Code is the tool that Anthropic's Founder's Playbook names for writing, testing, or shipping software. The guide calls it "the agentic coding environment for the engineers on your team" and lists direct codebase access, Plan Mode, diffs, and git integration. It runs in local, IDE, or sandboxed cloud environments.

According to the guide, this is where a lean team ships features across a growing codebase, migrates legacy code from the MVP days, and moves from prototype to production without waiting on more headcount. The two engineers would do the migration and the feature work there, and use Chat for quick questions.